**`claudeMdExcludes` in `.claude/settings.local.json`**

Placed in `.claude/settings.local.json`, Claude Code's `claudeMdExcludes` setting skips instruction files on one machine only. The following entry excludes a top-level CLAUDE.md and a rules directory from a parent folder:

```json
{
  "claudeMdExcludes": [
    "**/monorepo/CLAUDE.md",
    "/home/user/monorepo/other-team/.claude/rules/**"
  ]
}
```

The first pattern targets the monorepo's top-level CLAUDE.md, and the second covers the files under `other-team/.claude/rules/`. Patterns use glob syntax against absolute paths, and none of them can exclude an organization's managed CLAUDE.md.